**Q: I heard that deleting keys from an `ant apply` file is unreliable. So how do I get rid of a stale `metadata` entry?**

Delete it from the file and apply again. `metadata` keys are the exception: when you remove one from a Claude Managed Agents resource file, the Anthropic CLI's `ant apply` (`ant` 2.18.0 or later) does remove it.

The warning you heard concerns other keys inside a field, such as a toolset's `default_config` or the `permission_policy` within it. After deleting one of those, `ant apply` can report no change and keep the old value, and another update to the resource can reset it to the default without showing that in the plan. For such keys, write out the full value you want.